The platform engineer at a fleet-maintenance company keeps an offboarding checklist: remove the departing user, rotate the service accounts, close the ticket. The company's agents for parts ordering are built on Claude Managed Agents through Claude Models on Google Cloud (Anthropic managed), the Claude API run by Anthropic within reach of a Google Cloud project.

The checklist needs one more line. Whenever a user is removed or a service account is rotated, review the sessions and deployments that identity created. Access is checked only at creation, so running sessions continue and scheduled deployments (beta) keep firing after revocation.

An unwanted deployment is stopped by pausing, updating or archiving it. For an unwanted session, send a `user.interrupt` event with no `user.message` event after it, wait until the status is `idle`, and archive or delete it if it is no longer needed.